**Design note: choosing the right account during connector sign-up with Claude**

In the signing in with Claude beta, a person can sign up for our product while adding our connector in Claude. After they approve our sign-in request to `auth.claude.com`, we look for their account by `sub` from the ID token and then by email address. Throughout, we hold Claude's request, the saved authorization request that asks for access to the person's account with us. Two cases need explicit rules.

*The email address matches an existing account, and the person must log in to it first.* We keep Claude's request and ask for a new login. A login to the matching account lets us link it and move on to the permission screen, the page where the person allows Claude access. A login to some other account results in no link.

*The browser already had a session, we treated the person as logged out, and they signed in as someone else.* The choice of account is ours. We log the person in to the account we pick and name it on the permission screen. The `sub` must not be written to the account that the browser was logged in to beforehand.

Both paths end at the permission screen, where the person can still decline. We then redirect to the `redirect_uri` from Claude's request, with Claude's `state` and `error=access_denied`.

An extra login takes time, so we check the age of the saved request before completing it. Past 30 minutes, Claude refuses the redirect, so we don't send one and instead ask the person to connect again from Claude.